**Can our security service review what Claude is about to call, beyond the prompts?**

*We already screen prompts through Inference hooks and wondered how tool use fits in.*

Yes, through the tool call frame. When Claude produces tool calls, Anthropic sends your Claude Enterprise organization's AI security server a request whose `type` is `"tool_call"`, listing those calls together. It lands on the URL that already receives prompt frames, with matching headers, signature and top-level fields, so branch on `type` to tell them apart.

The decision is all or nothing. Your one verdict applies to every call in the frame, and there's no way to pass some while stopping others. Some tool calls might also be left out of the frame.